"Project HTML" with "Project archive" selected downloads a single standalone Claude Design project as a .zip file containing every file in it. Open the project and click "Share," or "Export" if the project has already moved to Claude. Choose "Project HTML," which sits under "More formats" for a slide deck. Keep "Project archive" selected and click "Export." The download is free and doesn't count toward usage limits.